Someone packaging a local MCP server as an MCPB bundle for the first time can create the manifest interactively, and can later confirm that it matches the schema before building the archive. The `@anthropic-ai/mcpb` package handles both jobs, through `init` and `validate` respectively, in the testing steps of the build-mcpb skill from anthropics/claude-plugins-official:

```bash
npx @anthropic-ai/mcpb init
npx @anthropic-ai/mcpb validate
npx @anthropic-ai/mcpb pack
```